**Checking an outcome's result on a Managed Agents session**

A `result` of `satisfied` appears in the example response for archiving a Claude Managed Agents session with the beta endpoint `POST /v1/sessions/{session_id}/archive`. Beside it are the outcome's `description` ("Produce a 2-page summary as summary.md"), an `explanation` ("All five sections present with inline citations."), the `iteration` number, a `completed_at` timestamp and an `outcome_id` that begins with `outc_`. The record has type `outcome_evaluation` and is an entry in the session's `outcome_evaluations` list.